MCP tunnels are not supported on Claude Models on Google Cloud (Anthropic managed), the Google Cloud platform that Anthropic operates. That platform generally matches the first-party Claude API in feature availability, and MCP tunnels are one of its listed exceptions. Their status is a definite "No". This differs from "unconfirmed", which marks features that haven't been verified either way and may work when tested.